**Q: Set `autoCompactWindow` on my Claude Code subagent. No idea if it was accepted. How do I check?**

Use the debug log. Start Claude Code from your shell with the debug flag:

```bash
claude --debug
```

Then search the debug log for this string:

```text
invalid autoCompactWindow
```

That search tells you whether Claude Code ignored the value in your subagent's frontmatter. If it did, compare your entry with the requirements: `autoCompactWindow`, which makes one subagent compact earlier than it otherwise would, takes a token count of `100000` or more, written as a plain integer like `200000`. The field also requires Claude Code v2.1.296 or later.